**`Couldn't send feedback:` followed by a sentence about your organization**

When the colon after `Couldn't send feedback` in Claude Code is followed by a statement about your organization, the organization refuses feedback. Two examples of that statement are `Feedback has not been enabled for your organization.` and `Feedback collection is not available for organizations with custom data retention policies.` After such a refusal, the `/feedback` command can reply for seven days that it is disabled by your organization's policy.